Claude for Small Business was launched by Anthropic in May. At launch it was a set of connectors and ready-to-run workflows that put Claude inside the tools that owners depend on. When Anthropic later announced new workflows and integrations for the product, the company reported that it had been installed more than 900,000 times since its release.